`user.message` and `user.interrupt` are two client-sent events in Claude Managed Agents. A `user.message` event delivers a user message to the session. A `user.interrupt` event interrupts the agent while it is running. Both go to the session through `POST /v1/sessions/{id}/events`, which the Python SDK exposes in its beta namespace as `client.beta.sessions.events.send`.